The tunnel client's `doctor` command, which shows how a Claude Enterprise MCP tunnel client connects to Anthropic, runs once per gateway pod on Helm. Wait for the rollout to end and for the pod list to contain no old pod, then run the second command for each pod listed, with its name in place of `<pod>`. Replace `mcp-tunnel` if your install has another name.

```bash
kubectl -n mcp-tunnel get pods -l app.kubernetes.io/component=gateway

kubectl -n mcp-tunnel exec <pod> -c tunnel-client -- \
  /tunnel-client doctor --config /etc/tunnel-client/config/tunnel-client-config.yaml
```